**Q: We resell Claude through Amazon Bedrock and are setting up Enterprise Frontier Safeguards. Who actually creates the storage for each customer, and does the Region matter?**

Enterprise Frontier Safeguards (EFS) keeps retained prompts and responses in customer-controlled storage, which on Bedrock means an S3 bucket and a KMS key. For each eligible end customer, you first decide who holds them: you, as the platform, or the customer. The holder does the creating, following AWS's bucket and key instructions for EFS.

The Region does matter. Create the bucket and key in the Region where you'll create that end customer's Bedrock project. If the project is going into `us-east-1`, the bucket and key go there too, so tell a customer who holds their own storage which Region you plan to use.